A `resources[]` entry with `"type": "memory_store"` gives a Claude Managed Agents (beta) session a memory store, which is workspace-scoped memory that persists across sessions. The entry has this form:

```json
{"type": "memory_store", "memory_store_id": "..."}
```

Two conditions apply. The entry works only at session-create time, so a session that already exists cannot gain a store afterward. The store named by `memory_store_id` must also be unarchived, because archived stores cannot be attached to new sessions.